Code execution and document creation are among Claude's built-in capabilities. A person who wants Claude to handle a particular task or workflow can add a skill, which is a folder of instructions, and Anthropic says that skills pair well with built-in abilities like those two. The claim appears in the introduction to the "Complete Guide to Building Skills for Claude."